The Environment Setup guide for Zoom Team Chat is a file in the team-chat skill of the Zoom plugin, a partner-built Claude plugin in Anthropic's knowledge-work-plugins GitHub repository. Its path is `partner-built/zoom-plugin/skills/team-chat/concepts/environment-setup.md`. The guide describes itself as a "Complete guide to configuring your Zoom Team Chat development environment, obtaining credentials, and setting up your app." The plugin around it helps with planning, building and debugging Zoom integrations.